**Four values from the poller, one from the host**

The work ID, environment ID, session ID, and environment key all reach a Claude Managed Agents (beta) spawn script without any setup on your part. They appear as `ANTHROPIC_WORK_ID`, `ANTHROPIC_ENVIRONMENT_ID`, `ANTHROPIC_SESSION_ID`, and `ANTHROPIC_ENVIRONMENT_KEY`. A base URL is your responsibility: unless `ANTHROPIC_BASE_URL` was set on the host where the poller runs, the script doesn't receive it. The poller that claims work, sets the four variables, and calls your sandbox-launching script is `ant beta:worker poll --on-work`.